`AnthropicGoogleCloud` already rejected credential options that it doesn't authenticate with, and the v1 TypeScript SDKs extend that rule to the other platform clients for Claude. The AWS, Bedrock and Foundry clients and `AnthropicVertex` now take only their own platform's credentials and throw an `AnthropicError` for any other credential option. To see which options a given client refuses, read the doc comment on that client's constructor.